`custCreate` and `ssoCreate` are two of the Zoom user-creation actions listed in the Zoom plugin's "User and Meeting Creation Chain" guide (anthropics/knowledge-work-plugins). By the guide's description, `custCreate` creates a user without email, relies on manual activation and is best for custom workflows. `ssoCreate` creates an SSO (single sign-on) user, who is activated through SSO login, and the guide matches it to enterprise SSO.